Setup of Anthropic's commercial-legal plugin finishes with a chance to correct and try out the new practice profile. The user sees a summary rather than the full file and is asked what is wrong, and is then prompted to connect a research tool. Next come starter skills matched to what hurts, such as a renewal tracker for someone who said renewals sneak up on them, followed by an offer to test the playbook on a contract. A final note explains that every answer can be changed. These five steps close the `cold-start-interview` skill in claude-for-legal.